An on-call engineer for a utility-bill auditing service gets a ticket reading only "agent stopped, no report." The job's TypeScript worker had exited its loop and recorded nothing about why, leaving her with no lead.

Claude Managed Agents marks this kind of ending. When a `session.status_idle` event has `stop_reason.type` equal to `retries_exhausted`, the stop is a terminal failure, unlike `end_turn` (normal completion) or `requires_action` (waiting on the client). The client should break out of the stream loop and then call `sessions.retrieve()` to check the error state:

```ts
let failed = false
for await (const event of stream) {
  if (event.type === 'session.status_terminated') break
  if (event.type === 'session.status_idle') {
    if (event.stop_reason.type === 'requires_action') continue
    failed = event.stop_reason.type === 'retries_exhausted'
    break
  }
}
if (failed) console.error(await client.beta.sessions.retrieve(session.id))
```

Attaching that retrieved session to the ticket gives the on-call engineer the error state to work from.